**Q: We route file-editing jobs to either Claude Sonnet 4.6 or Claude Opus 5.5. Does including the text editor tool weigh the same on both?**

No, the newer model pays more for the same tool. Putting `text_editor_20250728` in a Claude API request adds 745 input tokens on Claude 4.6 and earlier models, which covers Claude Sonnet 4.6. On Claude 4.7 and later models, including Claude Opus 5.5, it adds 974, and Claude Mythos Preview also uses the 974 figure. Your two routes therefore differ by 229 tokens per request for this tool.

Neither number replaces anything. They are extra input tokens stacked on the request's base tokens, so add them to your prompt size when you estimate, then apply the input price of the model that handles the job.